To set aside a place for a user's preferences that outlasts any one Claude Managed Agents session, a Python developer creates a memory store (public beta) and tells the agent what it holds. That explanation is read by the agent, so its audience is the model rather than a person. It goes in the `description` argument of `client.beta.memory_stores.create`, next to `name`:

```python
store = client.beta.memory_stores.create(
    name="User Preferences",
    description="Per-user preferences and project context.",
)
print(store.id)
```

The final line prints an ID such as `memstore_01Hx...`.